**Keeping operator-provisioned skills out of a Claude Code container or CI session**

Some Claude Code sessions, such as those running inside a container or a CI job, should not pick up the skills that an operator placed in the system-wide managed skills directory. Claude Code can be told to leave that directory's skills unloaded. The switch is the environment variable `CLAUDE_CODE_DISABLE_POLICY_SKILLS`, and the value that turns loading off is `1`. In Windows PowerShell it looks like this:

```powershell
$env:CLAUDE_CODE_DISABLE_POLICY_SKILLS = "1"
claude
```